**Dispatching on `toolset_name` and `name`**

`toolset_name` is the field that marks a `tool_use` block as a computer action when a Claude API request uses the computer use toolset `computer_toolset_20260801`; its value is `"computer"`. The `name` field says which member tool was called. Dispatch on the two together, as the pair (`toolset_name`, `name`). There are two reasons: a custom tool in the same request can share a member's name, and a later toolset version can add members.